Removing a conversation from view in Claude for Team or Enterprise users

To stop a conversation from appearing among past chats, a user on a Claude Team or Enterprise plan can delete that chat. Once deleted, it no longer shows in the history the user sees in the product. There is a caveat: apart from the history on display, Anthropic holds data in backend systems as well, and that retention is described in separate guidance.